Some Zoom meeting UUIDs contain `/` or `//`, and these need extra handling before they go into a Zoom Reports API path such as `https://api.zoom.us/v2/report/meetings/{id}`. According to the Zoom plugin's minutes-calculation guide, one round of URL encoding is not the rule for such an ID: it is encoded, and the result is encoded again. The guide calls this double-encoding and applies it only when `meetingId.includes('/')` is true.

```javascript
encodeURIComponent(encodeURIComponent(meetingId))
```